**Where `stop_sequences` are matched**

`stop_sequences` are compared only with what Claude writes outside thinking. In a Claude API request with thinking on, a listed sequence that turns up during Claude's reasoning leaves the response running. With the fields below, `END` written in thinking has no effect on when the response finishes, while `END` outside thinking is matched.

```json
{
  "thinking": {"type": "adaptive"},
  "stop_sequences": ["END"]
}
```